Jun administers his company's Zoom Marketplace app. A developer has handed him a running integration with two modules and asked him to fill in where Zoom should send event notifications. He is unsure whether one address covers both, and what the address should end with.

The integration is built on Zoom Rivet, where a module's receiver is the part that accepts webhooks. The rivet-sdk skill in the partner-built Zoom plugin (anthropics/knowledge-work-plugins) gives two rules for wiring Marketplace event subscriptions. The endpoint URL must target each module's receiver port, and the endpoint path should include `/zoom/events`.

Both follow from the architecture the skill describes: webhooks arrive as `POST /zoom/events`, and in Rivet's sample patterns each module runs its own receiver port. Jun should ask the developer for each module's port and point each subscription at the matching one.